Remote Control is the Claude Code feature for reaching a local session from a phone or browser. A local session is one in the terminal, in an IDE, or in the Desktop app with **Local** selected, and it runs on the user's own machine. Remote Control differs from a cloud session, which runs Claude Code on cloud infrastructure. With Remote Control the session is still local, and the other device is used to steer it.